A game studio is choosing how its C# dialogue tool should talk to the Claude API. The lead developer likes typed classes, but fears getting stuck if the studio wants some part of the API that the library has no class for yet. The fallback plan is to skip the library and hand-write every HTTP call.

That concern does not rule out the Anthropic C# SDK. The SDK is typed for convenient use of the documented Claude API, which covers everyday work such as passing a `MessageCreateParams` to `client.Messages.Create` and receiving a `Message`. It also supports working with parts of the API that are undocumented or not yet supported.

The studio can therefore build its dialogue tool on the `Anthropic` NuGet package, using typed classes for documented features, with the SDK still usable where its types do not yet reach.